**The 800-pixel breakpoint for mod panes in VS Code**

A width of 800 pixels decides where the Claude Code VS Code extension puts a mod's pane. Below it, the chat panel draws the pane above the prompt box, and content past 12 rows has to be scrolled. At 800 pixels or more, the pane docks beside the conversation. A mod that wants a shorter layout for the narrow case can read the position in its JavaScript `ui.render` hook: `e.props.placement` is `'inline'` for the narrow panel and `'dock'` for the wide one, where `e.viewport.isFullscreen` is also `true`.